**Worked Example: A Project Manager's Requests Through the Productive Connector**

Consider a project manager at an agency who has connected Claude to a Productive workspace through the Productive connector. The connector's marketplace listing says it gives Claude secure access to the workspace so that a user can get answers and get work done without switching tabs. The requests below are illustrative, and each is matched to an ability the listing states.

*"What are my open tasks?"* Asking about open tasks is one of the listing's own examples, alongside logging time against a project, checking where a budget stands and drafting a page.

*"Add a subtask to the homepage task, assign it to our designer and set a due date."* This falls under project management, where the connector can create and update projects, tasks and subtasks. Assignees, due dates, statuses and dependencies are all included.

*"Start a timer."* Later: *"Stop it, and correct yesterday's entry."* Time tracking covers starting and stopping timers, and it covers logging, updating and deleting time entries. Managing timesheet submissions belongs to the same area.

*"Where does this project's budget stand, and what about margin?"* Under budgeting and finances, the connector can check budget and margin status.

*"Create an expense for the stock photos."* Expenses are one of four financial record types that the connector can read and create. The others are invoices, payments and purchase orders.